**Q: Do I have to interrupt a subagent thread that's waiting for tool approval before I can archive it?**

No, you can archive it as it stands. Claude Managed Agents (beta) requires a session thread to be idle before it is archived, and `requires_action`, the state of a thread parked on a pending tool call, counts as idle for this purpose. The interrupt step is needed only for a thread that is currently running: send it a `user.interrupt` with its `session_thread_id`, then archive it once it is idle. One kind of thread falls outside this rule. A thread belonging to a dynamic workflow run can't be archived while that run is open.